Ines runs a gateway that sits between AI applications and many upstream servers. Her team reviews the workflow instructions passing through it, and she wants to stamp each one with a note saying where it came from and that it was checked.

SEP-2640, the Model Context Protocol (MCP) Skills Extension, created 2026-04-23 and marked Final, leaves room for this. A skill is a directory containing a `SKILL.md`, served as MCP resources. Intermediaries such as her gateway MAY attach provenance or verification annotations through the `_meta` field.

The keys belong under a reverse-domain prefix of her own. She cannot use `io.modelcontextprotocol.skills/`, because that prefix is reserved for the extension itself.

One limit affects her planning: the extension assigns these annotations no semantics. SEP-2640 does not define what her "checked" stamp means or what a receiving application does with it.